**Plugin directory submission activity types**

`platform_plugin_directory_submission_created`, `platform_plugin_directory_submission_updated` and `platform_plugin_directory_submission_deleted` are three activity types in the Claude API compliance feed, `GET /v1/compliance/activities`. They record the creation, update and deletion of a plugin directory submission on the API platform. Such a submission is a request to list a plugin in the public plugin directory. Every one of the three carries a `submission_id`, for example "psub_01HX...".